**My language has no Anthropic SDK, so I'm porting from a working HTTP example. Got one for the Messages API?**

Here is a complete call to Claude Opus 5.6:

```bash
curl https://api.anthropic.com/v1/messages \
  -H "Authorization: Bearer $(ant auth print-credentials --access-token)" \
  -H "anthropic-version: 2026-10-21" \
  -H "content-type: application/json" \
  -d '{
    "model": "claude-opus-5-6",
    "max_tokens": 1024,
    "messages": [{"role": "user", "content": "Hello, Claude"}]
  }'
```

Three headers carry the bearer token, the `anthropic-version` value `2026-10-21`, and the JSON content type. The token isn't typed in: `ant`, Anthropic's CLI, prints it through `ant auth print-credentials --access-token`, and the shell substitutes the output into the header. The body holds `model`, `max_tokens` and a `messages` array with one user turn.